zoom-video-sdk-flutter is a skill in the partner-built Zoom plugin for Claude, which is kept in the GitHub repository anthropics/knowledge-work-plugins. It is meant for Flutter apps that build custom real-time video session experiences with the Zoom Video SDK. Its description names four areas of coverage: the `flutter_zoom_videosdk` package, event-driven architecture, session lifecycle handling and mobile platform integration patterns. The skill's file sits at `partner-built/zoom-plugin/skills/video-sdk/flutter/SKILL.md`.